An open-source project wants its GitHub Actions jobs to draft release notes with the Claude API. A maintainer starts writing a script to download the provider's public signing keys and paste them into Anthropic's configuration.

That script isn't needed. Workload Identity Federation's default JWKS mode, `discovery`, finds the issuer's public key set itself. Anthropic fetches `<discovery_base or issuer_url>/.well-known/openid-configuration`, reads `jwks_uri` from that document, and downloads the JWKS from there.

The mode fits identity providers that serve a standard OIDC discovery document on the public internet. Most managed providers support this, including EKS, GKE, Cloud Run, GitHub Actions and Entra ID. The issuer's `jwks` field has this shape:

```json
{ "type": "discovery", "discovery_base": "https://..." }
```

The `discovery_base` field is optional. Set it when the discovery URL differs from the registered `issuer_url`.